# Incident review: clipped answers and lost cache in a Claude Sonnet 5.5 tutoring app

**Setup.** A math tutoring app on the Claude API ran Claude Sonnet 5.5 with adaptive thinking at `low` effort, the setting that mainly controls how much the model thinks. A "hard problem" button raised effort to `high` for one question.

**Symptom 1: the button invalidated the prompt cache.** It worked by rewriting the request's top-level `effort` value. On Claude Sonnet 5.5, a different top-level value from one request to the next invalidates the cache. The team moved to a per-message effort change, a beta feature that alters the level partway through a conversation and leaves the cache intact. This was possible because the app used adaptive thinking. Under `between_tools`, the setting that runs the model without up-front thinking, the same change would have returned a 400 error.

**Symptom 2: later questions stayed slow.** The first fix inserted only the change to `high`. A per-message change isn't limited to one turn: it remains in force for all later turns until a new change replaces it. The conversation now gets two changes:

1. To `high`, placed before the student's hard problem.
2. Back to `low`, placed after Claude's answer.

**Symptom 3: some answers ended mid-sentence.** The `max_tokens` limit had been sized for a request with no thinking. The app never received thinking content, yet on Claude Sonnet 5.5 that thinking still counts toward the limit. The team raised `max_tokens` to cover thinking plus the expected reply. They noted for their separate agentic coding tool that the recommended value there is 128,000, the model's maximum, with the response streamed.